`$client->beta->agents->update()` modifies a Claude Managed Agent from the PHP SDK. The agent ID goes first as a positional argument, followed by `version:` with the agent's version and named arguments for the fields being changed. After a change, the `version` on the returned object is the newly created one.

```php
$updatedAgent = $client->beta->agents->update(
    $agent->id,
    version: $agent->version,
    system: 'You are a helpful coding agent. Always write tests.',
);
echo "New version: {$updatedAgent->version}\n";
```